The build fails before a bike-share company's TypeScript agent ever runs. It is meant to let Claude work a desktop dock-maintenance program, and the developer put every name into one import line.

A driver for the computer toolset (beta in the TypeScript and Python SDKs) draws on two modules. The base class, `ToolError`, options, call context and result types come from the toolsets helper. The per-tool input types come from the beta resources.

```typescript
import {
  BetaAbstractComputerToolset20260801,
  ToolError,
  type BetaComputerCursorPositionResult,
  type BetaComputerToolsetOptions,
  type BetaScreenshotResult,
  type BetaToolsetCallContext
} from "@anthropic-ai/sdk/helpers/beta/toolsets";
import type {
  BetaComputerCursorPositionInput,
  BetaComputerKeyInput,
  BetaComputerLeftClickInput,
  BetaComputerScreenshotInput,
  BetaComputerTypeInput
} from "@anthropic-ai/sdk/resources/beta";
```

Python divides things differently: input types are in `anthropic.types.beta`, `ToolError` is in `anthropic.tools`, and the base class is in `anthropic.tools.computer`. In both languages the input module covers every computer tool, including those that have no input fields.